Publishing to Threads, Facebook Pages and LinkedIn Pages from a Claude chat is supported by the Windsor.ai plugin. Instagram gets a longer list of actions in the plugin's Claude marketplace listing: four post formats (image, carousel, video and story) plus comment management, which means replying to, hiding or deleting comments. Every such action runs only after Claude has asked the user for confirmation.